**Adding Candid for a whole Team or Enterprise organization**

*Org owner, Claude Team plan. How do I add Candid for my staff?*

As the organization owner, you add it from the admin area. The steps are the same on Team and Enterprise plans:

1. Go to **Admin settings > Connectors**.
2. Select **Browse connectors**.
3. Search for **Candid** and select it.
4. Select **Add to your team**.

The Candid connector gives Claude access to Candid's data on 1.9M+ nonprofits and foundations, and it is in beta with core functionality available. Note that this owner route begins in Admin settings, whereas individual users start from Settings > Connectors.